A project manager at an AI app-building platform is scheduling work so that Anthropic can separate each customer's Claude API traffic. The platform also offers those customers zero data retention (ZDR). Her draft plan leaves all ZDR tasks blocked until the engineers ship their request changes.

That dependency isn't required. Setting up user profiles involves creating a profile for each end customer (a customer using Claude through the platform), sending the profile's ID on every request made for them, and checking that requests carry an ID. A third step applies when ZDR is offered in promptable offerings on certain models: accept terms covering end customers' traffic, then check which end customers are eligible and split traffic into workspaces.

The organization can start this ZDR step before it finishes the others. She can schedule the terms acceptance while the engineers are still building profile creation.